**Q: SEP-1686 is marked Final, so I assume I can treat it as the definitive rulebook for implementing MCP tasks today. Correct?**

No. Final status means that SEP-1686 ("Tasks", created 2025-10-20) is frozen as a historical record. It documents the experimental tasks feature of the Model Context Protocol (MCP) that shipped in the `2025-11-25` specification, as the design stood when it was accepted. Changes made to the protocol after finalization are not reflected in it.

For authoritative requirements, use the current MCP specification together with its changelog. SEP-1686 remains useful for understanding why tasks were proposed and what the accepted design looked like, but where the proposal and the current specification differ, the specification is the one to follow.